**`400` on a tag grouping that works for a child organization**

These two groupings each fail with a `400` error when the key belongs to a parent organization, one that reports across child organizations:

```
group_by[]=tags.claude_project[cost_code]
group_by[]=tags.claude_apps[cost_code]
```

The first uses project tags, and the second includes chat and session tags. Filters on either kind of tag fail the same way, since tags aren't shared and every organization has its own. In Claude Platform's Usage and Cost Analytics API (beta header `analytics-usage-cost-2026-08-24`), the way around the error is to repeat the request with each child organization's Analytics API key.